The design sketch for a pet-supply retailer's competitor tracker shows a Managed Agents agent that reads rival stores' promotion pages. The retailer reaches Claude through Microsoft Foundry, and the developer hopes that choosing a deployment hosted on Anthropic rather than on Azure will make the sketch work.

Hosting does not change this point. For Microsoft Foundry, the web fetch tool, which retrieves full content from webpages and PDFs, is listed for the Messages API only, with all models. Managed Agents is listed for neither Azure-hosted nor Anthropic-hosted deployments.

On Foundry, the tracker should send Messages API requests with a `web_fetch` tool in `tools`. Hosting then determines the version: Azure-hosted deployments support only `web_fetch_20250910`, and Anthropic-hosted ones support all versions. Web fetch in Managed Agents is available on the Claude API, Claude Platform on AWS, and Claude Models on Google Cloud (Anthropic managed).